# Claude Code deep links and the `claude-cli://` scheme

A deep link, in Claude Code, is a URL that begins with `claude-cli://` and opens Claude Code in a new terminal window. It can carry two pieces of context: a working directory for the session and a prompt to pre-fill. Pre-filling places the text in the input box only. Nothing is sent until the user presses Enter.

The mechanism resembles `mailto:` links. An email client handles `mailto:` URLs, and in the same way Claude Code registers `claude-cli://` with the operating system as a custom URL scheme. A click then sets off four steps:

1. The browser or app that displays the link hands the URL to the operating system.
2. The operating system recognizes the `claude-cli://` prefix and starts Claude Code.
3. A fresh terminal window appears, with Claude Code running in the directory that the link named and the link's prompt waiting in the input box.
4. The user reads the prompt, changes it if needed, and sends it with Enter.

Two consequences follow from the operating system's role. The first concerns location. A link can be hosted anywhere, but the session always starts locally, on the computer where the click happened. Ten engineers who click one shared link each get a session on their own machine.

The second concerns setup. The operating system needs a handler for the scheme before it can act on a click. To make links open on a given machine, the user first sends a prompt in an interactive Claude Code session on that machine, so that Claude Code registers its `claude-cli://` handler. An engineer who moves to a new laptop does this step there as well.